Omar teaches an evening coding class and wants to run a unit on interactive interfaces for Model Context Protocol (MCP) servers. He was burned once by abandoned sample projects, so he wants to know whether someone looks after the examples and learning material.

The topic is MCP Apps, the official extension for interactive user interfaces over MCP. In the MCP Apps Working Group charter (initial version 2026-05-21), the developer experience and ecosystem adoption workstream has the status Maintained, the only headline workstream with that label. It covers the reference host, authoring tools, examples, documentation, accessibility, and discovery coordination. Ido Salomon (@idosal) is its champion. Omar can base lessons on the reference host and examples, assign the "Build an MCP App" guide, and check the modelcontextprotocol/ext-apps GitHub issue tracker for live work.